The cluster that hosts a ferry operator's crew-rostering MCP server can't reach `api.anthropic.com`. Its engineer is linking that server to claude.ai and has to decide who creates the certificates.

An MCP tunnel in Claude Enterprise offers three options for the proxy's server certificate and its certificate authority (CA). Choose the first that fits:

1. **Your own server certificate**, when the CA key must stay out of the deployment. You create a dedicated CA, and you issue and renew the certificate.
2. **Your own CA**, when the deployment can't have a setup token or access to `api.anthropic.com`. You create the CA, and its key is in the deployment.
3. **Setup token**, when neither fits. The CA key is in the deployment.

The engineer deploys with Helm and accepts the key in the cluster, so option 2 applies. She tells the Owner that no setup token is needed.